Before provisioning anything for a supply-forecasting agent, a developer wants to know two things: whose key encrypts the safety records, and whose staff looks at flagged cases. The answers depend on where the workspace keeps its Sealed Safety Data, the encrypted prompts, responses and model reasoning.

With Enterprise Frontier Safeguards (EFS), the beta Zero Data Retention option for eligible organizations, the data goes to the customer's bucket. It is encrypted with the customer's own key, which is the recommended choice, or with an Anthropic-managed key. The customer's team always reviews Safety Cases, the cases that automated safety monitoring flags.

On the default option, Anthropic managed, Enterprise Data Controls covers both questions. The reviewer is either a small, specialized team at Anthropic or the customer's team, and encryption uses either an Anthropic-managed key or the customer's key. Holding the key is therefore possible under both options.